A complete export of a Claude Enterprise organization's browser side panel conversations needs three sets of Compliance API endpoints, because several kinds can coexist. The chat endpoints cover side panel chats in the unified Claude experience. Remote session endpoints cover conversations run as cloud Cowork sessions, labeled `product_surface` `cowork_remote`. Local session endpoints cover the classic side panel and scheduled shortcuts on the user's machine, labeled `claude_in_chrome`. All three originate in the Claude in Chrome extension.